# Code review: a Python accumulator for Claude API thinking streams

This function builds content blocks from parsed Claude API stream events. The request sends the `thinking-token-count-2026-05-13` beta header, which adds `estimated_tokens` to `thinking_delta` events.

```python
def on_delta(event, blocks, state):
    delta = event["delta"]
    if delta["type"] == "thinking_delta":
        blocks[event["index"]]["thinking"] += delta["thinking"]
        state["tokens"] = delta["estimated_tokens"]
```

**Redacted blocks crash it.** A `redacted_thinking` block holds encrypted data for reasoning that was redacted for safety, and it has no text field. Estimate events can still arrive for such a block, so the append raises a `KeyError`. Hand-written block builders have to expect this case.

**The count is overwritten.** An estimate covers only the reasoning tokens since the one before it, approximately. The values must be summed, and `null` (Python `None`), which marks an event without an estimate, must be skipped. Billing figures belong to `usage`, not to this total.

```python
def on_delta(event, blocks, state):
    delta = event["delta"]
    if delta["type"] == "thinking_delta":
        block = blocks[event["index"]]
        if block["type"] == "thinking":
            block["thinking"] += delta["thinking"]
        estimate = delta.get("estimated_tokens")
        if estimate is not None:
            state["tokens"] += estimate
```

**A note for later code.** After the stream closes, `block["thinking"]` may still be `""`. A summary can be absent even when the response finished normally, so rendering code needs a path for the empty string. Such a block should not be filtered out of the history: if it has a `signature`, the encrypted full thinking, it goes back to the API like any other thinking block.